For monetary relief, the FTC has to go through §19 or administrative process, because §13(b) gives it no authority for such relief. Anthropic's claude-for-legal product-legal plugin records this point in its Product Legal Currency Watch (current as of May 2026) and observes that the settlement calculus changes as a result. The 2021 case it names for the holding is AMG Capital.